**How specific should my rubric be for a Claude Managed Agents outcome? Mine says "data looks good" and the agent keeps revising.**

That wording is a likely cause. In Claude Managed Agents (beta), an outcome is a task sent with a `user.define_outcome` event, and a separate grader scores each iteration of the agent's work against your rubric. The grader scores every criterion independently, so a vague line gives it nothing firm to check and produces noisy revision loops.

Write criteria that are explicit and gradeable on their own. "CSV has a numeric `price` column" names something the grader can look for in the artifact, whereas "data looks good" describes only an impression. Go through the rubric line by line and replace each impression with a checkable statement.